**Q: So here's a puzzle. My Claude Opus 5.5 agent is deep in a tool loop, I send back the tool outputs, add the effort-changing system message right after, and nothing seems to change. Did I break something?**

Probably not, since this matches the defined timing. Per-message effort on the Claude API (beta `mid-conversation-output-config-2026-07-01`) is set with a message like this:

```json
{"role": "system", "content": [], "output_config": {"effort": "<effort level>"}}
```

When that message follows a turn made up solely of `tool_result` blocks, the change is deferred. It takes effect at the next user turn that brings new input. More tool-result-only turns won't activate it, so expect the new effort level once the user contributes something new.